**Can Claude check my Sent balance and account status through the connector, and is there a way to send the Sent team feedback?**

Both are possible. On the account side, the Sent connector lets Claude check your account details, your balance, your onboarding and your KYC status. The tools for this include `account.get`, `balance.get` and `onboarding.status`. For feedback about the connector itself, there is a separate tool named `feedback.send`, which passes your connector feedback to the Sent team. Claude's access is limited to the Sent organization and Sender Profile that you authorize.